The Anthropic cookbook's worked example of a flattened batch request measured what happens when a tool loop's inputs are pre-fetched and sent as one Claude API batch request. The flattened run cost roughly half as much as the interactive configuration. It also held its pass rate less firmly, because flattening changes how the model reasons. A second tradeoff concerns prompt caching: cache hits inside a concurrent batch are best-effort. The cost figure is directional and not a guarantee, so it needs validating on the project's own workload.